**The `PluginState` declaration for `$.state`**

`PluginState` is the interface in which a Claude Code mod declares the values it keeps in `$.state`, its session-long reactive storage. The declaration goes in a TypeScript type declaration file inside `declare module 'claude-code'`. The outer key is the plugin's name, and each entry beneath it gives one value and its type. For a plugin named `hello-tabs`, saved as `hello-tabs/types/index.d.ts`:

```typescript
declare module 'claude-code' {
  interface PluginState {
    'hello-tabs': {
      tab: 'one' | 'two'
      count: number
    }
  }
}
```